**Personal access token for the Claude Security API**

A personal access token is what you set up first in order to use the Claude Security API. You create it in Claude Security settings. With the token in place, the API can pull findings, meaning the vulnerabilities that Claude has reported, into your ticketing, vulnerability management, and reporting tools. Claude Security is the code scanning capability built into Claude.ai, available as a beta feature to Claude Enterprise accounts.